# Worked example: reading what one agent request cost

A developer runs the Python Claude Agent SDK research agent from the Claude Cookbook notebook "Hosting your agent" (May 22, 2026) in Docker and wants to know what a single request consumed. The request asked `claude-sonnet-4-6` to summarize an existing conversation after a container restart. The `ResultMessage`, the summary that closes each run, gave this excerpt:

```json
{
  "num_turns": 1,
  "total_cost_usd": 0.028029,
  "usage": {
    "input_tokens": 7108,
    "cache_creation_input_tokens": 0,
    "cache_read_input_tokens": 0,
    "output_tokens": 447,
    "server_tool_use": {"web_search_requests": 0, "web_fetch_requests": 0},
    "service_tier": "standard",
    "speed": "standard"
  },
  "structured_output": null,
  "type": "ResultMessage"
}
```

**How much work did it take?** One turn, with no tools. Both counters in `server_tool_use` were 0. By contrast, the two earlier requests in the session searched the web and reported `num_turns` of 3.

**How many tokens, and what price?** Input came to 7,108 tokens and output to 447, for roughly $0.028.

**Why not use the reply message's figures?** The `AssistantMessage` streamed earlier in that response listed `output_tokens` as 0. The count of 447 and `total_cost_usd` appeared in the final `ResultMessage`.

**What does the excerpt omit from `usage`?** Three entries: `cache_creation`, which splits into `ephemeral_1h_input_tokens` and `ephemeral_5m_input_tokens`; `inference_geo`; and `iterations`, a list that here held one entry with the same 7,108 and 447 counts.

**Where is the answer itself?** The `result` field, left out above for length, repeated the agent's final text in full. The reply was plain text, and `structured_output` was `null`.